Omar, a marketing operations specialist, is writing an internal guide before his team starts running streaming TV ads through Claude. He wants the exact names of the actions for creating, publishing and looking up the team's campaigns.

His team uses Vibe.co, a self-serve streaming TV platform, and its Claude marketplace listing names the tools (callable actions) that the connection gives Claude. Eight concern campaigns, strategies and advertisers.

For campaigns there are four: `create_or_update_campaign`, `publish_campaign`, `list_campaigns` and `get_campaign_details`. Strategies have `list_strategies` and `get_strategy_details`. Advertisers have `list_advertisers` and `get_advertiser_details`.

Omar notes that creating and publishing are separate tools. He adds two statements from Vibe.co: new campaigns are saved as drafts, and publishing always asks the user to approve before anything goes live or spends money.